**How to stream and collect Claude's text with `converse_stream` (Amazon Bedrock, Python)**

These steps assume that `client` is your Amazon Bedrock client, `model_id` identifies the Claude model you are calling, and `add_user_message` is a helper that adds a user message to a list.

**Step 1: Look at the raw events.** Build the message list, call `converse_stream`, and loop over the stream in the response.

```python
messages = []
add_user_message(messages, "Write a 1 sentence description of a fake database")
response = client.converse_stream(messages=messages, modelId=model_id)

for event in response["stream"]:
    print(event)
```

Every event is printed as it arrives, so you see the response come in chunks instead of all at once. An event is one item yielded by the stream, and several types will appear in the output.

**Step 2: Pick the events you need.** Basic text generation requires only one type, `contentBlockDelta`. Those events hold the generated text chunks meant for your users, and the rest can be skipped.

**Step 3: Reach the text inside each event.** Test for the type with `if "contentBlockDelta" in event:`, then read `event["contentBlockDelta"]["delta"]["text"]`.

**Step 4: Display and accumulate.** Replace the loop from step 1 with this one, which starts from an empty string, prints each chunk and appends it:

```python
text = ""
for event in response["stream"]:
    if "contentBlockDelta" in event:
        chunk = event["contentBlockDelta"]["delta"]["text"]
        print(chunk, end="")
        text += chunk

print("\n\nTotal Message:\n" + text)
```

The sentence builds up on screen while the loop runs. When the loop ends, `text` holds the whole message, and the last line prints it under the heading "Total Message:".